The organization that creates the user profiles is the only Anthropic organization to which a platform should link its AWS accounts or Google Cloud projects. This applies to platforms sending user profile IDs (per-end-customer identifiers) to Amazon Bedrock or to Claude Models on Google Cloud (Google managed). Every account or project whose requests carry those IDs gets linked. The platform's own usage should run in a different account or project, and that one can stay unlinked. A platform can't undo a link itself.